Ingrid runs several Claude Code conversations that send each other messages while she migrates a billing service. She moves one of them out of its terminal so it can keep working unattended. Afterward another conversation lists it twice, and its messages keep landing in the terminal she left.

What she did is called backgrounding a session, done with `←` or `/background`; the result appears in agent view, the research-preview screen opened with `claude agents`. The duplicate came from versions before Claude Code v2.1.260. There, the old terminal could stay listed as a second interactive session under the conversation's name, and a session that had messaged the conversation before the move kept delivering to that terminal. Version 2.1.260 made the other sessions' agent listing show the conversation once, as its background session, and stopped their messages from reaching the original terminal. Updating to that release or later resolves both symptoms.